An on-call engineer for a bookkeeping assistant is paged because flagged messages stopped loading. She has a 400 response in front of her and can't tell whether to call the person who manages the encryption key or the one who manages storage.

On a Safety Cases API message read (a request to read a flagged message), a 400 response names its cause in `error.details.error_code`:

- `cmek_key_disabled` means that your customer-managed key refused the read.
- `storage_bucket_unreadable` means that your bucket refused the read.
- `customer_storage_refusal_unattributed` means that either the key or the bucket refused. Anthropic can't tell which one, so both need checking.

Her response carries the third code, so she calls both colleagues. Once the cause is fixed, she tries the read again. Should the 400 continue, the next step is to contact the company's Anthropic account team.